**Q: Does `platform_telemetry_destination_updated` give me a full before-and-after diff of the destination's config?**

Only a partial one. In the Claude Compliance API's feed (`GET /v1/compliance/activities`), this activity records previous and current values for four settings alone: the endpoint URL, the traces URL, the content mode and the workspaces type.

The event covers more than those four. It records updates to a telemetry destination's configuration, including state changes and changes to its workspace scope, meaning the type or the list set through an update's `workspace_ids`. Workspaces that an update put on or took off the list are also recorded as separate activities, `platform_telemetry_destination_workspace_added` and `platform_telemetry_destination_workspace_removed`, so query those types to follow list changes.